A customer review that already carries a reply from the business owner should not receive another one from Claude. For that reason, drafting is preceded by a check on whether the owner has responded, and reviews that turn out to be answered are left alone. Both the check and the rule against a second response are specified in review-reputation, a skill in Anthropic's Small Business plugin (repository anthropics/knowledge-work-plugins).